The observer pattern is how event listeners work in the Zoom Windows Meeting SDK, according to the Zoom plugin's guide in anthropics/knowledge-work-plugins. Once a listener is passed to a controller's `SetEvent` method, the SDK holds it internally and invokes its methods as events occur. The developer never calls those methods directly. The guide also says the SDK manages the listener lifecycle, and it advises creating listeners with `new` and letting the SDK handle cleanup.

```cpp
// SDK maintains the listener internally
audioCtrl->SetEvent(new AudioEventListener());
```